A graduate student wants help going through recorded research group meetings. He has set up the plugin directory, but the connection to his meeting service does not show up in his client at all.

This is the case that the partner-built Zoom plugin for Claude describes as the MCP server not appearing in the client. The Zoom MCP server is the endpoint that exposes Zoom tools, and the plugin bundles a connector for it. The plugin's troubleshooting guide gives three checks. The student confirms that the plugin is enabled, confirms that `ZOOM_MCP_ACCESS_TOKEN` is set, and restarts Claude Code so that the bundled MCP server restarts.

If the variable turns out to be unset, this command sets it before the restart:

```bash
export ZOOM_MCP_ACCESS_TOKEN="YOUR_ACCESS_TOKEN"
```